`roles/claude.admin` is the role needed to apply for Enterprise Frontier Safeguards (EFS, in beta) on Claude Models on Google Cloud (Anthropic managed). It is held on the Google Cloud project whose Claude organization applies. The counterpart on Claude Platform on AWS is the Admin role in the Claude Console, selected at sign-in from the AWS Console. On either platform, the applicant also needs Organization Admin in each Claude organization that the company already linked in the Verification Portal.